**My caption box fills up and the newest lines disappear off the bottom. How does the React example in the Zoom plugin keep the latest text in view?**

The `LiveTranscription` component for the Zoom Video SDK for Web scrolls its caption panel automatically. It attaches a ref to the scrolling `div`, and a `useEffect` that depends on the `transcriptions` state array sets the element's `scrollTop` to its `scrollHeight`, which moves it to the bottom whenever that array changes.

```typescript
const containerRef = useRef<HTMLDivElement>(null);

useEffect(() => {
  if (containerRef.current) {
    containerRef.current.scrollTop = containerRef.current.scrollHeight;
  }
}, [transcriptions]);
```

The ref is placed on the caption container with `<div className="transcription-content" ref={containerRef}>`.